**Worked Example: A First Session with Superclock**

This example follows a person who has found Superclock in the Claude marketplace. Superclock is a plugin that lets someone set real alarms on their iPhone from a conversation with Claude.

**Adding the plugin.** The person follows the "Add to Claude" link on the listing. Among the included parts is a connector, the component that links to an outside service. It is named Superclock, and the address it connects to is `mcp.superclock.app`.

**First connection.** The person connects Superclock and asks, "What can this do?" Both a first connection and that question are occasions for `superclock-onboarding`, one of the plugin's skills (named parts that each describe a job and when it applies). The setup it describes has an order. Connecting Superclock comes first. After that comes a check that an iPhone, or a Mac in the case of timers, is signed in.

**A request that falls outside.** Next the person writes, "Read my calendar and see when my first meeting is." Reading a calendar is among the requests that the skill `superclock-cannot-do` is meant for. That skill sets out what Superclock is unable to do, and its stated purpose is that an assistant says so instead of pretending. The intended answer here is a plain statement that Superclock cannot read the calendar.

The same skill would apply had the person asked Superclock to read their texts, contacts or Health data, or to pick the apps that a time limit counts.